`user-profiles-2026-03-24` and `user-profiles-2026-08-18` are legacy beta headers for the Claude API's user profiles, the records of end-users or companies that a platform serves through the API. Under either header, the returned `UserProfile` object has no `external_user_details` object. Each header instead serves the platform's own reference for the entity, `reference_id`, as a top-level field named `external_id`. The `user-profiles-2026-08-18` header additionally serves the account-opening time, `onboarded_at`, under the name `external_user_onboarded_at`.